**Reporting checkout health as weather**

To give an on-call channel a compact reading of system health, the status routine in Anthropic's anthropics/oncall-kit repository borrows weather words. In its fictional weather-week log, a decline rate at 1.9× baseline and climbing is rated `overcast` per the `ONCALL.md` tier table, while other cycles come out `sunny` or `partly_cloudy`. If none of the posting conditions, called gates, fires during a full cycle, nothing is sent, on the grounds that the channel's picture is already current. This label is the weather routine's mood.